**Will the file's contents be sent, or just its name?**

The answer depends on where the reference is written in an `ant` command (Anthropic's CLI for the Claude API). In a body passed on stdin, or in a structured flag value such as `--message '{...}'`, a quoted `"@./prompt.txt"` is swapped for what the file holds. On a plain scalar flag that swap is unreliable. Stdin bodies have a gap too: certain nullable strings nested in an object transmit the path as text. The mechanism is called an `@file` reference.